**Which host and credentials list Claude memory stores on Bedrock?**

An AWS access key ID, a secret access key and a session token are what the documented example uses to list memory stores on Amazon Bedrock. Curl signs the request with AWS SigV4 through `--aws-sigv4 "aws:amz:$AWS_REGION:bedrock"`, takes the key pair through `--user`, and carries the token in `x-amz-security-token`. The request goes to `https://bedrock.$AWS_REGION.amazonaws.com/anthropic/v1/memory_stores`, where `$AWS_REGION` stands for the AWS region. That address belongs to List Memory Stores (Amazon Bedrock), a beta Claude API endpoint.